**Preserved thinking: each block depends on its past**

Preserved thinking binds every thinking block, the content block that holds Claude's reasoning, to whatever stood ahead of it in the conversation. For a multi-turn agent on the Claude API, the rule that follows is short: new questions, responses and tool results go on the end of the history, and earlier messages stay as they were. With the Python SDK, every change to the history is an append:

```python
messages.append({"role": "user", "content": question})
messages.append({"role": "assistant", "content": response.content})
messages.append({"role": "user", "content": results})
```